Before approving a new email add-on for his team's agents, an engineering manager named Tomás wants a plain inventory of what comes in the package, so he can tell each developer which part to look at.

The AgentMail plugin in the Claude marketplace, which gives an agent its own email address, lists six components under "What's included":

- `agent-email-patterns`, architecture patterns for agents that communicate over email
- `agentid`, for creating accounts at third-party services with AgentID
- `agentmail`, for building with the TypeScript or Python SDK
- `agentmail-cli`, for operating AgentMail from a shell
- `agentmail-mcp`, for configuring or troubleshooting the hosted MCP server
- `agentmail-toolkit`, for adding AgentMail tools to agent frameworks

Tomás can point the shell scripters to `agentmail-cli`, the application developers to `agentmail`, and the people working in agent frameworks to `agentmail-toolkit`.